Model freezing means fixing which Claude model an app will run on before any round-by-round prompt tuning begins. An eval-driven cost-reduction search requires it because prompt improvements do not transfer across models. Measured gains of +30 points on one model family and +15 points on another were each specific to the model they were found on. A prompt climb run ahead of the freeze is wasted, as its wins belong to a model that the search may later replace.